Compared with Microsoft Foundry (hosted on Anthropic), Microsoft Foundry (hosted on Azure) omits seven models from its list for classifier refusals in the Messages API. Such refusals occur when a safety classifier declines a request. The omissions are the entire Fable family (Claude Fable 5.2, Claude Fable 5.1 and Claude Fable 5), the entire Mythos family (Claude Mythos 5.2, Claude Mythos 5.1 and Claude Mythos 5) and a single Opus model, Claude Opus 5.6. All seven appear under the Anthropic hosting.